Two engineers at a travel company edit the same hosted agent on the same afternoon, and one overwrites the other's prompt without noticing. Their manager wants a way to catch that.

Claude Managed Agents versions its agents. An agent is created once and referenced by its ID from then on. The `version` number starts at 1 and goes up with each update that changes the config; an update that changes nothing returns the existing version.

On an update, `version` is optional, and that choice decides what happens in a collision. Passing the current version makes it a concurrency guard: if someone else has updated the agent in between, the numbers mismatch and the request fails with a 409. Omitting it applies the update unconditionally, and the last write wins. Had both engineers sent the version they started from, the second would have received a 409.